**`McpServerProvenance.built_in` (TypeScript Agent SDK)**

`built_in` is an optional field on `McpServerProvenance`, the TypeScript Agent SDK type that identifies the MCP server behind an `mcp__*` tool. Its type is `true | undefined`. On hook inputs, `true` means the Desktop app or the VS Code extension started the session and identifies the MCP server as its own. The field requires Agent SDK v0.3.337 or later, a newer release than the v0.3.274 that the rest of the type needs.

```typescript
type McpServerProvenance = {
  name: string;
  source: string;
  built_in?: true;
};
```